**`Shell command permission check failed for pattern "..."`**

`Shell command permission check failed for pattern "..."` is the error Claude Code shows when a deny rule matches one of a skill's injected commands. These are the `` !`<command>` `` placeholders whose output is inserted into the skill before Claude receives it. Claude Code checks each of them against the permission rules first, and they never prompt for permission while the skill renders. A deny match therefore brings no approval prompt and aborts the skill invocation.